An organization's account owner or owners are the contacts Anthropic recommends for data privacy questions about a Claude for Work plan account. Claude for Work refers to the Team and Enterprise plans, and a Claude for Work plan account is a member's account associated with one of them. Anthropic encourages members with such questions to contact these owners within their organization.